**Q: I'm curious what happens when Claude is fairly sure some code is exposed but just can't follow the path all the way through. Does the Claude Security plugin still count it in the attack surface results?**

It doesn't. Stage 1 (Default Attack Surface Reduction) of the Claude Security plugin's attack-surface-analysis skill requires a reachability trace, a recorded code path from an entry point to the candidate code. When Claude cannot complete that trace, the instruction is to mark the candidate unproven and keep it out of every claim and every count. The item does not vanish silently, though: the report names what blocked the trace, so the reader can see why the candidate stayed unproven.